`pause_turn` is a `stop_reason` value that the Claude TypeScript SDK's beta tool runner (`client.beta.messages.toolRunner`) handles by itself from `@anthropic-ai/sdk` 0.121.0: the runner resumes the paused turn. A streaming loop that inspects `stop_reason` after `finalMessage()` should therefore let `pause_turn` continue, just as it does `tool_use`, and not treat it as a cut-off tool input.